**I parse my judge model's verdicts as XML. Can that break even when the verdict looks fine?**

Yes. The recorded end-to-end run of the Claude Cookbook guide "Retrieval augmented generation" (July 2, 2024), with Claude 3.5 Sonnet as judge, logged this:

```
ERROR:root:XML parsing error: mismatched tag: line 13, column 2
```

The verdict in question was about prompting with XML tags, and the judge's `<explanation>` text mentioned `<thinking>` and `<answer>` literally, without closing them. The judge had still written a clear ruling, `<is_correct>true</is_correct>`, yet the parse failed. So a parsing error doesn't mean the judge rejected the answer; look at the raw verdict, especially when the question being graded is itself about tags.